Claude Sonnet 4.5 gathered information differently from Claude Sonnet 4 in the experience of Francesco Signoretti, Engineering Lead on HubSpot's Developer Experience AI team. "I've seen Claude Sonnet 4.5 asking for four pieces of information at the same time, whereas Claude Sonnet 4 was more sequential in the way it asked for information," he said. Signoretti added that the change let HubSpot speed up its development process even further.